**Patching takes us forever. How do we find out where the delay is?**

Michael Moore, Anthropic's Cybersecurity Lead, recommends an audit of recent cases in his December 2026 article "Seven security projects for defenders to start now." Take your last 20 critical vulnerabilities and map where the time went between disclosure and a verified fix in production. As you do, separate the hours spent working from the days spent waiting for an owner, an approval, a test environment, or a maintenance window. This is his first step for the project of shortening vulnerability and patch timelines.